Someone in the middle of a task in another legal plugin may not know that a relevant community skill exists. Anthropic's claude-for-legal repository addresses this with a check that happens during the task, inside whichever plugin is in use, to see if the community has something relevant. The component doing the check is related-skills-surfacer, which is part of the Legal Builder Hub plugin.